User Profiles became generally available in the Anthropic TypeScript SDK with version 0.136.0 on 2026-10-20. A day later, on 2026-10-21, version 1.1.0 added enforcement status, enforcement actions and a filter to user profiles. Version 1.4.0, released on 2026-11-02, added `user_profile_id` to two other resources, External Keys and Workspaces.